**Getting an MCP server listed**

Priya built a tide-forecast server for the Model Context Protocol (MCP) at a small marine charter company. So far she has shared it by emailing a repository link to other developers, and she wants it listed somewhere people can search.

The MCP Registry fits that goal, and `mcp-publisher` is the official command-line tool for publishing a server to it. The Registry hosts only metadata, not artifacts, so the tool sends a description of her server rather than its code. A package-based server must be published to its package host, such as npm, first.

She has two ways to install `mcp-publisher`: download a pre-built binary (available for macOS, Linux and Windows) or use Homebrew:

```bash
brew install mcp-publisher
```

The MCP Registry is in preview, so breaking changes or data resets may occur before general availability.